Grouping agent deployment and agent session activities by workspace needs a fallback, because entries from the Claude API's `GET /v1/compliance/activities` endpoint do not always name a workspace. On these activity types, for example `platform_agent_deployment_paused` or `platform_agent_session_created`, the workspace field can be missing, and it can be null when present. Code should handle both cases instead of assuming a string. The field in question is `workspace_id`.